**Does `env` replace the whole environment, and do my values always win?**

*I assumed passing a dict in the Python Agent SDK wipes inherited variables like it does in some subprocess APIs, and that nothing overrides it.*

Neither assumption holds. The `env` field of `ClaudeAgentOptions` (`dict[str, str]`, default `{}`) is merged on top of the inherited process environment rather than replacing it. A settings file's `env` block can override your values, so check there, and check the `setting_sources` option, if a variable doesn't take effect.

One variable to know is `CLAUDE_AGENT_SDK_CLIENT_APP`, which identifies your app in the User-Agent header:

```python
from claude_agent_sdk import ClaudeAgentOptions

options = ClaudeAgentOptions(
    env={"CLAUDE_AGENT_SDK_CLIENT_APP": "my-review-bot"},
)
```